`name` and `description` are optional String arguments of the `anthropic_beta_organization_webhook` resource in the Anthropic Terraform provider. `name` is a short label for the webhook endpoint, and `description` holds notes about it. Removing either argument from the configuration keeps its current value. Clearing one requires setting it to an empty string:

```terraform
name        = ""
description = ""
```